**Our whole team shares one key. What should the usage endpoint return?**

*Our credential helper prints the same key for everyone in the department. When Claude Desktop calls `GET /api/oauth/usage` on our LLM gateway, should I just return that key's totals?*

Return `404` instead. Claude Desktop presents whatever limits you send as the requesting user's own. With one key printed for several users, each person would see the shared key's limits and read them as personal figures.

The same `404` is the general way to tell Claude Desktop to show no limits, so you can use it whenever your gateway shouldn't report any. Separately, when the credential does identify one user and that user has no limit, you can answer `200` with an empty `limits` list.